**Browser use in Claude Cowork**

Browser use is the Claude Cowork capability in which Claude drives a web browser as part of a task. Because it reaches things on the user's own computer, it requires the Claude Desktop app to be open on that machine. This holds even for a cloud session, where Claude's work runs on Anthropic's servers instead of the computer. Cowork is available on paid plans (Pro, Max, Ultra, Team, and Enterprise), and the desktop app runs on macOS, Windows, and Linux (beta).